### Adding an MCP tool to a loop built for custom tools

*My Python loop for Claude Managed Agents matches on `event.type`, then `event.evaluated_permission`, for `agent.custom_tool_use`. Will it also handle approvals for MCP and built-in tools?*

No. Those calls arrive as `agent.mcp_tool_use` and `agent.tool_use` events, so add a branch for them:

```python
if event.type in ("agent.tool_use", "agent.mcp_tool_use") and event.evaluated_permission == "ask":
    client.beta.sessions.events.send(
        session_id=session.id,
        events=[{"type": "user.tool_confirmation", "tool_use_id": event.id,
                 "result": "allow" if approve(event) else "deny"}],
    )
```

You write `approve()`; have it deny when nobody is watching the run. A basic loop like yours has other gaps. It doesn't handle dropped streams or restarts, and it stops on a tool error or a failed send. If an interrupt closes a call before the tool starts, such as during approval, the tool still runs.